# Anatomy of a Managed Agents Deployment File

In Claude Managed Agents, a deployment runs an agent on a schedule. It is created during setup along with the agent and environment, and because it holds the kickoff itself, runtime code has no message to send per run and no session loop to maintain. With the `ant` CLI it is a Markdown file, `deployments/<name>.md`. The SDK equivalent is `deployments.create()` with `schedule`, `initial_events` and `async_tools`, called once the agent and environment IDs exist.

## Parts of the file

- **References.** The agent and environment are named by path. A reused environment is the exception: its `env_...` ID goes in `environment_id`.
- **Frontmatter.** This holds `schedule`, `async_tools` and the rest of the create body.
- **Body.** The Markdown text becomes a `user.message` kickoff.

For an Outcome kickoff, `initial_events` goes in the frontmatter and the body stays empty. A file uses one form or the other, never both.

## Applying it

For a weekly digest agent, the deployment joins the other two files in one command:

```sh
ant apply --dry-run -v agents/digest.md environments/digest.yaml deployments/digest.md
ant apply agents/digest.md environments/digest.yaml deployments/digest.md
```

The first line displays every field of the plan without changing anything. The second prompts before creating, and repeating it after an edit updates the resources. In a shell with no terminal it only prints the plan and exits. It proceeds only with `--yes`, which signals that the user approved the plan.

## Exercising it

A weekly schedule need not mean a week's wait. `POST /v1/deployments/{id}/run` fires a manual run, which also serves as the smoke test. To collect the output, read `session_id` from the newest `deployment_runs` entry, open that session's Console URL, and list its artifacts in Python with `files.list(scope_id=session_id)`.